Organizers of a marathon series keep their back office in Java and want Claude to look up race-day weather. Nobody on the team wants to write the code that shuttles tool requests and results back and forth.

The Claude Java SDK includes a tool runner, in beta, represented by `BetaToolRunner`. It runs tools when Claude calls them and manages conversation state. The builder nests two parts: `initialMessageParams` holds the first request, including each tool added with `addTool`, and `maxIterations` bounds the loop.

```java
BetaToolRunner runner = client.beta()
    .messages()
    .toolRunner(ToolRunnerCreateParams.builder()
        .initialMessageParams(MessageCreateParams.builder()
            .model(Model.CLAUDE_OPUS_5_6)
            .maxTokens(1024)
            .addUserMessage("What's the weather in Boston and Chicago?")
            .addTool(getWeather)
            .build())
        .maxIterations(10L)
        .build());

for (BetaMessage message : runner) {
    // Read each response here.
}
```

An ordinary enhanced `for` loop yields each response as a `BetaMessage`. With message history left unmodified, the loop exits when a response contains no tool calls.